**How much detail is available for a member's personal Plugin**

A Plugin that a member keeps in a personal plugin marketplace is not shown in reduced form to the organization's API credentials. It appears with as much detail as an organization-owned Plugin, and its files are downloadable from the version archive endpoint. Such a download can leave a record on the Compliance API activity feed. The Claude API call that surfaces these Plugins is List Plugins, `GET /v1/organizations/plugins`, which serves Claude Enterprise organizations without HIPAA readiness enabled and does not serve Claude Platform (Claude Console) organizations.